# How to document a table with the data-context-extractor domain template

The data-context-extractor skill in Anthropic's Data Analyst plugin provides a Markdown template for domain reference files, which are documents describing the tables, metrics and query patterns of one data domain. These steps cover one entry in the template's Key Tables section.

**Step 1: Choose the table.** The template's tips advise starting with the most-queried tables instead of trying to document everything.

**Step 2: Fill in the header fields.** Record where the table lives, what it contains and when to use it, its primary key, how often it updates and with what lag, and its partition column if it has one.

```markdown
### [TABLE_1_NAME]
**Location**: `[project.dataset.table]` or `[schema.table]`
**Description**: [What this table contains, when to use it]
**Primary Key**: [COLUMN(S)]
**Update Frequency**: [Daily/Hourly/Real-time] ([LAG] lag)
**Partitioned By**: [PARTITION_COLUMN] (if applicable)
```

**Step 3: Describe the important columns.** The column table has four headings: Column, Type, Description and Notes. Notes is the place for a gotcha, some context, or a remark that the column is nullable. Column-level detail is meant only for important columns, so obvious ones like `created_at` are skipped.

**Step 4: List relationships.** State which other tables this one joins to and on which join key, and which child tables it is the parent of through a foreign key.

**Step 5: Spell out nested/struct fields, if the table has any.** Each gets a line in the form `[struct_name].[field_1]` followed by a description. The tips call for noting these fields explicitly because they trip people up.

**Step 6: Repeat the format for the next table.** When writing queries against these tables later in the file, use real table and column names so the samples stay runnable. The tips rate real query examples above abstract descriptions.